**Q: We already restrict Code in Claude Desktop on 3P with `allowedEgressHosts`, `allowedWorkspaceFolders` and `blockReadsOutsideWorkingDirectories`. So turning on the iOS Simulator stays inside those limits, correct?**

No, it doesn't. With `iosSimulatorEnabled` on (macOS 15 or later with Xcode), Claude's simulator tools build and run apps outside Code's sandbox, and none of those three keys limits them.

In practice, a build runs the project's scripts. The simulator uses the Mac's own network, whatever `allowedEgressHosts` lists, and it can open files in the home folder, whatever `allowedWorkspaceFolders` and `blockReadsOutsideWorkingDirectories` say. Decide whether to enable `iosSimulatorEnabled` on that basis, not on your existing folder and network rules.